Counting rows, a site reliability engineer finds that her gateway returns both `claude-sonnet-5-5` and `claude-sonnet-5`, yet Claude Code's `/model` picker gained a row only for the second. She is about to file a bug.

Nothing is broken. Gateway model discovery, the opt-in startup read of `/v1/models` on an Anthropic Messages gateway, gives an ID no row of its own when the picker already covers it. That happens in three cases:

* The ID is exactly the same as an existing row's ID.
* The two IDs are different spellings of one Fable version.
* The ID names the model that a built-in alias currently resolves to, so only the alias row is shown.

While `sonnet` resolves to `claude-sonnet-5-5`, the discovered `claude-sonnet-5-5` folds into the `sonnet` row, and `claude-sonnet-5` keeps a separate one.